**I've sat through plenty of AI coding demos where someone builds a to-do list and clicks through features one by one. I assume the Virtual Claude Code Workshop from Anthropic and Tenex is the same sort of thing?**

That assumption doesn't match how Anthropic describes it. The Virtual Claude Code Workshop promises to show "Claude Code on a real codebase, not a to-do app." The codebase is a fintech merchant console that attendees have never seen before. The work starts from a real ticket, and the change is planned before a single line of code gets written. The session presents all of this as one continuous workday instead of a tour of individual features.